**The three windows of `rate_limits` in the Claude Code status line JSON**

`rate_limits`, present for claude.ai Pro, Max and Ultra subscribers or behind a Claude apps gateway with a spend limit, holds up to three windows after the first API response. `five_hour` and `seven_day` each have `used_percentage` and `resets_at`. `spend_limit` (v2.1.251 or later) has those two plus `used_usd`, `limit_usd` and `period`; these three can be absent and need v2.1.284 or later on both Claude Code and the gateway. Any window may be missing independently, and Claude Code drops one after its `resets_at` time passes.

```json
"spend_limit": {
  "used_percentage": 62.8,
  "resets_at": 1740787200,
  "used_usd": 314.12,
  "limit_usd": 500,
  "period": "monthly"
}
```